In the corporate-legal `/written-consent` skill from Anthropic's claude-for-legal repository, the body of the consent template has three layers. "WHEREAS" recitals come first, giving in one or two sentences the relevant facts and why the board is being asked to act. A "NOW, THEREFORE, BE IT RESOLVED" clause then states the specific action approved. "RESOLVED FURTHER" clauses follow with related or implementing resolutions, such as which officers may sign documents. When one consent covers several actions, the WHEREAS/RESOLVED block is repeated for each additional action.